Chainguard's remediation recommendations are custom fixes written for a particular customer's code after Mythos vulnerability hunting. They cover two areas: first-party code, meaning the code the customer's own team wrote, and the open source dependencies the application relies on. On Claude Marketplace, Chainguard says these recommendations give teams "a path to secure code, not a list of risks."